Pupils on a beginners' programming site chat with a helper that fixes their code, and they often type a follow-up while it is still working. The helper runs on Claude Haiku 4.5, and the developer is weighing Claude Haiku 5.5 against Claude Sonnet 5.5.

Either choice comes with targeted guidance. Prompting Claude Haiku 5.5 and Prompting Claude Sonnet 5.5 both address mid-turn user messages and verification on coding tasks, the two topics closest to this product.

The Haiku guide describes differences from Claude Haiku 4.5, so it maps directly onto the current prompt. Further differences there include search, JSON output with your own tools, early stopping in long agent prompts, and system prompt adherence in chatbots. The Sonnet guide uses another baseline, Claude Sonnet 5. The developer should read the chosen model's guide before the general prompting techniques.